When an admin sets up a new GitHub Enterprise (GHE) configuration, the Compliance API activity feed can report which instance it points to. The instance's hostname goes in `hostname`, a custom port other than the HTTPS default goes in `port`, and the name the configuration was given goes in `display_name`. Any of the three may be missing or null, while `ghe_configuration_id` is always present. This record in `GET /v1/compliance/activities` is the `GheConfigurationCreated` object, with type `ghe_configuration_created`.